**What order does Claude's prompt cache read a request in? I'm trying to work out which edits are safe.**

In a Messages API request, the `tools` array comes first in the cached prefix. The top-level `system` field sits ahead of every message, and the `messages` follow it. Prompt caching reuses a prefix that stays the same between requests, so the earlier an edit lands, the more it throws away. Changing `tools` invalidates the prompt cache for the entire conversation. Changing the top-level `system` field alters the beginning of the prompt and invalidates the cache for everything after it. Appending leaves the prefix alone, which is why supported models such as `claude-opus-5-6` accept mid-conversation system messages (stable) and mid-conversation tool changes (beta), both added at a later position in `messages`.